**Glossary: the vocabulary for classifying an offering built on Claude**

These terms apply when a business builds on Claude and offers its customers Enterprise Frontier Safeguards (EFS) or, on certain models, zero data retention (ZDR).

**End customers.** The customers of your business, who reach Claude through what you built.

**Open-ended instructions.** End customers tell Claude what to do in their own words by typing requests. A system prompt that your product adds does not change this label.

**Limited instructions.** You alone write the instructions. End customers take part by clicking a button, picking an option, or supplying content.

**Open-ended output.** End customers can get back whatever they ask for, because they can have Claude produce nearly anything, such as an essay, code, or a video of any scene.

**Limited output.** What comes back is restricted to what your product allows, for example listings from your catalog or answers about the person's own bookings.

**Promptable offering.** An offering in which the instructions and the output are both open-ended.

**Non-promptable offering.** An offering that reliably limits the instructions, the output, or both. One limited side is sufficient.

**Enforced limit.** The only kind of limit that counts toward a non-promptable classification. Your product has to enforce it with guardrails, and a system prompt alone is not enough.

The terms combine as follows, assuming that every limit shown is enforced:

| Instructions | Output | Classification |
|---|---|---|
| Open-ended | Open-ended | Promptable |
| Limited | Open-ended | Non-promptable |
| Open-ended | Limited | Non-promptable |
| Limited | Limited | Non-promptable |